**`created_at` and `expires_at` on an `APIKey` object**

A Claude API `APIKey` object has two timestamp fields. `created_at` indicates when the API key was created, and `expires_at` indicates when it expires. Both are RFC 3339 datetime strings, for example `"2024-10-30T23:58:27.427722Z"`. For a key that never expires, `expires_at` is `null` instead of a datetime.